**PR Steward's fallback environment**

PR Steward, which pushes fixes to pull requests in repositories where a Claude organization has turned it on, falls back in two steps when nobody has chosen an environment for it. If neither the **Default environment** under **Where it runs** nor a repository's **Environment** override is set on the **Claude Ship** page, it can use the organization's default environment; a self-hosted default, however, has to be selected explicitly, or replaced with another choice. When the organization has no default at all, PR Steward runs in an Anthropic-hosted environment that has no setup script and no environment variables.